**Model IDs that work with Resumable Messages**

Resumable Messages, a Claude API beta for continuing paused turns (header `resumption-2026-10-08`), lists fourteen supported models. Grouped by family, they are:

- Fable: `claude-fable-5-2`, `claude-fable-5-1`, `claude-fable-5`
- Mythos: `claude-mythos-5-2`, `claude-mythos-5-1`, `claude-mythos-5`
- Opus: `claude-opus-5-6`, `claude-opus-5-5`, `claude-opus-5`, `claude-opus-4-8`
- Sonnet: `claude-sonnet-5-6`, `claude-sonnet-5-5`, `claude-sonnet-5`
- Haiku: `claude-haiku-5-5`

Haiku has a single entry, and `claude-opus-4-8` is the only listed model with a version number below 5.